Devon, a build engineer, has unpacked Zoom's Linux meeting kit and is looking at a pile of headers, shared libraries and a translation file. He needs to know where each belongs in the project.

The Linux Meeting SDK guide in the Zoom plugin for Claude defines a demo layout. Headers from `h/` go to `demo/include/h/`. The `lib*.so` files and the `qt_libs` folder go to `demo/lib/zoom_meeting_sdk/`, and the translation JSON file goes to that folder's `json/` subfolder. One more step is marked as required: a symlink named `libmeetingsdk.so.1` that points to `libmeetingsdk.so`, created inside `demo/lib/zoom_meeting_sdk/`.

```bash
cp -r h/* demo/include/h/
cp lib*.so demo/lib/zoom_meeting_sdk/
cp -r qt_libs demo/lib/zoom_meeting_sdk/
cp translation.json demo/lib/zoom_meeting_sdk/json/

# Create required symlink
cd demo/lib/zoom_meeting_sdk/
ln -s libmeetingsdk.so libmeetingsdk.so.1
```

Alongside these, the `demo` folder holds `meeting_sdk_demo.cpp`, `CMakeLists.txt` and `config.txt`.